# Briefing: what /pre-meeting rules out

**Subject:** the out-of-scope limits of the `/pre-meeting` skill in Anthropic's Claude for Financial Advisors plugin, which builds a prep document for a client review meeting.

**Trading and client contact.** The skill never places, stages or confirms a trade. It sends nothing to the client. The prep document is for the advisor, who decides whether to share it and does so through their normal workflow.

**Numbers.** Plan probabilities and performance are never invented.

**Holdings.** Stand-in holdings are excluded. A portfolio is not saved to the analytics platform on positions the advisor didn't supply. If a position won't resolve, a proxy (a substitute for that position) is never Claude's own selection. An advisor who asks Claude to choose one has not thereby named it.

**Estate and tax matters.** The skill gives no legal advice. Findings in these areas are flagged for evaluation by the advisor and, where relevant, the household's attorney or CPA. The skill does not act on them.

**Outside content.** Such material enters the document only from a connected, vetted provider. A web search that Claude chose to run does not qualify, and neither does anything recalled from memory.

**The research platform.** Two limits apply, one in each direction. No client data goes to the platform, so a query consists of the topic alone. Research also cannot stand in for client data: a finding never fills a missing household, portfolio, plan or meeting fact, and it never becomes a recommendation.